**My MCP server runs on an edge platform that only routes requests under a path prefix, so I can't serve `/.well-known/` at the root. Does that rule out OAuth with Claude?**

No. Host your protected resource metadata (the RFC 9728 JSON document naming your authorization server) somewhere else and point to it from your `401`. The `resource_metadata` URL in the `WWW-Authenticate` header can be any HTTPS location that serves the document, and it needn't be on the MCP server's origin.

For serverless or edge platforms with your routing limit, this pointer is the most reliable discovery path. Claude's fallback of probing well-known paths on the MCP origin works only where the platform serves `/.well-known/*`. Keep the status at `401`, since Claude ignores the header on a `200`.